The session-level `list_cost` in Claude Managed Agents, found in the `session.usage` event and in the session object's `usage` field, is the authoritative cost of a session. Each thread also reports a `list_cost` in its own `usage`, but those per-thread values do not sum to the session total. Two things cause the gap: the session figure additionally includes session running time, and every figure is rounded independently.